When comparing latency changes for a Claude API workload on an eval, caching gets measured ahead of the model settings. Next, the choice of model, the effort level and the thinking setting are varied jointly in one sweep, so they are not tuned one by one. Every resulting trio of model, effort and thinking has a name in the measured latency search: it is called a configuration.